**Q: Next sprint we attach memory stores to our self-hosted agents. Half the team tests on Macs. Is a writable working directory all the preparation needed?**

Plan for more than that. In Claude Managed Agents (beta), memory stores add their own requirements on top of the base host requirements for a self-hosted worker. The base covers a Linux or macOS host with `/bin/bash` at that exact path, plus `unzip`, `tar` and Node.js 22 or later for the TypeScript SDK.

For each attached store, the worker keeps a local copy under `/mnt/memory/<store>/`, which is separate from its working directory. On macOS, you must prepare the host first, before using memory stores. Treat that as its own step on each Mac, in addition to choosing a working directory that you can write to.